Controlling exactly when the following page is fetched calls for a manual loop over Claude API list results. In the Anthropic Ruby SDK, such a loop reads the current items from `data`, asks `#next_page?` whether more remain, and moves forward with `#next_page`. Prefer this pattern to the automatic `auto_paging_each` iterator when you want finer control over pages.

```ruby
anthropic = Anthropic::Client.new
page = anthropic.messages.batches.list(limit: 20)
loop do
  page.data&.each { |batch| puts(batch.id) }
  break unless page.next_page?
  page = page.next_page
end
```